**Q: I'd love to let Claude Code experiment without touching my main checkout. Can it work in a separate copy, and can my subagents do that too?**

Git worktree isolation does this, and it arrived in two releases. Claude Code 2.1.49 (February 19, 2026) added a flag that starts Claude in an isolated git worktree:

```
claude --worktree
claude -w
```

That release also let subagents use `isolation: "worktree"` to work in a temporary git worktree.

The next day, version 2.1.50 (February 20, 2026) added support for declaring it in an agent definition, so the agent runs in an isolated git worktree declaratively:

```
isolation: worktree
```

The flag suits your own session, and the `isolation` setting suits subagents and defined agents.